Amara writes a contract-drafting tool for a small law office. A response from the Claude API paused partway, and when her code tried to continue it, the call failed. Her code had trimmed some of the returned content before sending it back.

The failure was `resumption_request_changed`, a Claude API beta Messages error with HTTP status 400. It has two causes. Either the new request differs from the paused request in a field that it must keep, or the blocks appended to the request are not the complete blocks that were returned before the pause.

The error message names the first field that differs, which tells Amara where to look. If a field changed, she sends the same value as in the paused request. In her case she stops trimming and appends the complete blocks.